**We run Claude Code through Google Cloud's Agent Platform. Where do I tell it which project to use, and can I point it at our gateway?**

Two environment variables cover this, and both have `VERTEX` in their names. `ANTHROPIC_VERTEX_PROJECT_ID` holds the GCP project ID that Claude Code addresses its Google Cloud's Agent Platform requests to. `ANTHROPIC_VERTEX_BASE_URL` replaces the endpoint URL for that platform, which is what you want for a custom endpoint or for routing traffic through an LLM gateway.

Export them in your shell before launching `claude` if you need them for one terminal session. To apply them every time `claude` runs, add them under the `env` key in a `settings.json` file.